**Teaching a workshop where students make their very first call to Claude. What should each of them have ready beforehand? Must everyone use the same language?**

Each student needs two things: a Claude Console account and a credential. They can create the account, or sign in to an existing one, at https://platform.claude.com/. For the credential, they either sign in with the `ant` command-line tool (`ant auth login`, recommended for local development) or create an API key.

The tool for sending the request is their choice. cURL works straight from a terminal, the `ant` CLI has `ant messages create`, and students who prefer code can write a short program with an Anthropic SDK, such as the Python package `anthropic` or the TypeScript package `@anthropic-ai/sdk`.